**Q: My Managed Agents team has a researcher, a formatter, and a little triage agent, and the token spend is more than I'd like. I don't want to make the researcher shallower, though. What should I adjust?**

Adjust `effort` role by role. It is the main cost lever in a Claude Managed Agents (beta) multiagent team: higher levels let Claude spend more tokens per inference call, and lower levels cap that spend. Because `effort` lives in each agent's `model` object, every role gets its own level. Keep `high` on the researcher, whose work is judgment-heavy, and drop the formatter or triage agent to `low`. The researcher's budget isn't affected by that change. Not every model accepts every level, so an invalid pairing is rejected when the agent is created.